A growth marketer at a cybersecurity startup and his sales director disagree about whether a different offer on LinkedIn would bring better prospects. He wants to settle it with a proper trial, and the director insists that qualified pipeline must not be overlooked. The `linkedin-ads-experiments` skill in LinkedIn Ads Optimizer – Automations.app, a plugin in the Claude marketplace, designs such trials. Automations.app lists six things it designs LinkedIn Ads tests for: audience, offer, creative, Lead Gen Forms, bidding or measurement. An offer test is the one he needs. The tests come "with qualified-pipeline guardrails," which speaks to the director's condition. The skill's role is design: the plugin makes no account writes, uploads or spend, so the marketer has to launch the test himself.